Hana has inherited a Model Context Protocol (MCP) client and several servers from a contractor. Before approving more work, she wants to search the code for anything the protocol plans to drop.

As of MCP specification revision 2026-07-28, six features are Deprecated, meaning still specified but scheduled for removal. Four were deprecated in that revision: Roots, Sampling, Logging and Dynamic Client Registration. Two were deprecated earlier: the Sampling `includeContext` values `"thisServer"` and `"allServers"`, in revision `2025-11-25`, and the HTTP+SSE transport, in revision `2025-03-26`.

Those six make up Hana's audit checklist. For any match, existing implementations SHOULD migrate before that feature's earliest removal, and new code SHOULD NOT adopt it. The HTTP+SSE transport has the nearest eligibility point, the first revision released on or after 2026-09-03.